Samuel's organization runs Claude Enterprise with its own customer-managed encryption keys and keeps a single retention period for all data. Before gathering staff feedback inside Claude, he wants to know whether that setup allows it and what happens to the answers.

Anthropic's October 28, 2026 announcement covers both points for in-app surveys, the short feedback cards members see after a reply. The surveys can now be enabled for organizations that use customer-managed encryption keys. For organizations that set one retention period for all data, surveys and their responses are deleted on that schedule. Anthropic says in-app surveys are treated as the customer's data, so it accesses them only as necessary to operate the service. Because availability varies by configuration, Samuel can confirm eligibility in the Help Center.